**Handling a bare `example.com` from Claude**

A bare hostname is a possible `navigate` input from supported models such as `claude-sonnet-5-6`. Reading the host from it correctly means adding `https://` first whenever the string doesn't begin with a scheme.

```typescript
const SCHEME_PREFIX = /^[a-z][a-z0-9+.-]*:/i;

function withScheme(url: string): string {
  return SCHEME_PREFIX.test(url) ? url : `https://${url}`;
}
```

That fix inside your check doesn't carry over: the driver still receives Claude's original text. Run the identical test on URLs in both places, the driver's `navigate` and the URL policy (`urlPolicy` in TypeScript, `url_policy` in Python) of the beta browser toolset, so the checked and opened addresses match.